A media engineer is about to ask Claude for help with a contribution to a plugin for Zoom integrations. The request she has typed is three words long, and she doubts it says enough.

The Zoom plugin's CONTRIBUTING.md, in the GitHub repository anthropics/knowledge-work-plugins, gives four tips for contributors working with Claude:

- **Be specific.** The guide's example is "Create a use case for RTMS audio streaming to S3" rather than "write about RTMS".
- **Provide context.** Share relevant existing skills as examples.
- **Iterate.** Review drafts and ask for improvements.
- **Verify.** Always cross-check AI-generated content with official sources.

The guide separately warns that AI may hallucinate APIs or features, which is why it leaves technical accuracy to human review. She rewrites her request to name the exact use case, attaches a related skill from the plugin, and plans to check the result against Zoom's documentation.